When one page of message batches is all that a program has to show, a single call in the Anthropic Go SDK is enough. It returns a standard response object whose `Data` field holds the items. If more pages are wanted, a `for page != nil` loop ending in `page, err = page.GetNextPage()` walks through them, with `err` checked after the loop. The single-page call is the endpoint's `.List()` method:

```go
page, err := client.Messages.Batches.List(context.TODO(), anthropic.MessageBatchListParams{
	Limit: anthropic.Int(20),
})
if err != nil {
	panic(err.Error())
}
for _, batch := range page.Data {
	fmt.Println(batch.ID)
}
```